**Q: I pointed an `llm` grader at the trace to catch something that happens halfway through a long session, and the judge never notices it. My regex with quotes doesn't match either. What am I missing?**

Both problems come from how `trace` works in Claude Code plugin evals (v2.1.269 or later). As a grader's `target` or `focus`, `trace` presents the session as JSON, one message per line. An `llm` judge sees just the first 12 and the last 12 messages, so the middle of a long session is invisible to it. A `regex` grader sees every message, which makes it the better choice here.

Quotes and newlines inside the trace are JSON-escaped, so your regex has to match `\"` rather than `"`. This pattern matches `\"draft\"`:

```markdown
---
type: regex
target: trace
pattern: '\\"draft\\"'
---
```